**Q: Our data engineering work bottlenecks on a few specialists. How did Brex widen who can contribute?**

Brex's Data & Analytics team built an AI data engineering agent, described in Anthropic's October 2025 article on how Brex uses Claude Code. With the agent, any engineer can complete tasks that previously required specialized knowledge. One example is adding data tables, together with all the necessary file edits and test configurations. Sumeet Marwaha, Brex's Head of Data & Analytics, put the effect this way: "It's like a 4x speed increase across maybe 2x more people that are contributing." The estimate is his own and covers both faster work and a larger group of contributors.